The 3-statement-model skill in Anthropic's anthropics/financial-services repository defaults to a minimal blue/grey palette for cell fills in financial model templates: 3 blues, 1 grey and white. Claude is told not to introduce greens, yellows, oranges or multiple accent colors as fills. The palette is only a default, and it gives way when the user specifies otherwise or the template has its own color scheme.